An aggregate field that holds a sum where a mean was expected, or that counts per rep (repeated run) where per case was intended, can make a Claude API configuration look like a breakthrough that never happened. The safeguard is to set the aggregate aside and rebuild the figure you plan to report from the eval's raw rows. Take each case's `grade` value and recompute the headline number from those.